**A user attached a screenshot mid-chat and my cache got rewritten. Is that a bug?**

*The conversation was text-only until then. I thought an image added late couldn't affect what Claude had already cached.*

That is expected behavior. A change in the presence or absence of images anywhere in the prompt invalidates the prompt cache, and a new entry has to be created. Changing `tool_choice` does the same.

To keep getting cache hits on the Claude API, hold these consistent between calls:

- `tool_choice`
- image usage
- the thinking configuration
- `output_config.effort`

If your app adjusts any of these per turn, check that first when hits drop. A newly created entry appears in the response's `usage` as `cache_creation_input_tokens`.